"Draft Rebalance Plan" is a heading in the drift-analysis template of the portfolio-rebalance-review skill in Anthropic's Claude for Financial Advisors plugin. It appears only on a full rebalance prep, where it carries the plan table and totals from the skill's Step 4. Below them sits a single line with two possible values:

```
**Tax-advantaged accounts first:** [yes | the household has none]
```